**AnythingMCP: an overview**

AnythingMCP is an entry in the Claude marketplace that turns the APIs a business already runs on into MCP tools, meaning tools that Claude can use through the Model Context Protocol. The user does not have to write a connector. Two routes lead to a working tool. The first is a catalog of 180+ ready-made connectors, each added with one click. The second converts any REST, SOAP, GraphQL or SQL API into MCP tools.

The second route begins with something the user pastes in: an OpenAPI/Swagger URL, a WSDL, a GraphQL endpoint, a Postman collection or a database connection string. From that input AnythingMCP generates the tools, their schemas and the auth. Besides REST, SOAP and GraphQL, it works with three databases: PostgreSQL, MySQL and SQL Server.

Although the catalog runs past 180 connectors, the marketplace listing shows a short tool list. AnythingMCP exposes eight tools to Claude:

```
anythingmcp_describe_tool
anythingmcp_get_configuration_url
anythingmcp_get_workspace_guide
anythingmcp_list_connectors
anythingmcp_run_read_tool
anythingmcp_run_write_tool
anythingmcp_search_tools
kg_how_to_obtain
```

Seven of these names begin with the prefix `anythingmcp_`, and `kg_how_to_obtain` is the exception.

The product comes in two forms: self-hosted under the AGPL license, or as a cloud service. Its listing describes it as EU-hosted in Frankfurt and GDPR-ready, and says it was built in Freiburg, Germany.